**Design note: extra checks on `succeeded` batch results**

*Context.* Our pipeline submits Messages requests through the Claude Message Batches API and consumes the results once a batch ends. Every request then has one of four result types: `succeeded`, `errored`, `canceled` or `expired`. The last three cost nothing, and `succeeded` is the type that includes the message result. Two features call for inspecting a `succeeded` result before it moves downstream.

*Structured outputs.* When a request uses structured outputs to get a response that follows a schema, the result might, in rare cases, fail to match that schema even though its type is `succeeded`. The consumer reads the message's stop reason first. On models later than Claude 5.5, a stop reason can indicate when such a mismatch has occurred.

*Resumable Messages.* For requests that use Resumable Messages, a `succeeded` result can hold a paused turn. Continuing it depends on a resumption token, which can expire soon after the batch ends. The consumer checks for a pause and resumes the turn promptly.

*Consequence for scheduling.* Since that token may not last long past the end of the batch, the pipeline polls continuously. Using the Anthropic Python SDK, with `client = anthropic.Anthropic()`, `time` imported and the batch's `id` in `MESSAGE_BATCH_ID`, it checks once every 60 seconds:

```python
while True:
    message_batch = client.messages.batches.retrieve(MESSAGE_BATCH_ID)
    if message_batch.processing_status == "ended":
        break
    time.sleep(60)
```

Result handling, including the pause check, starts as soon as this loop exits.